**Q: Am I right that Common Room's compose-outreach skill treats a trial user differently from someone who has never heard from us?**

Yes, the two get different tones. The formats guide in the Common Room plugin's compose-outreach skill has a table that calibrates tone by context. For inbound leads, trial users and active community members, the tone is "Warm, helpful, collaborative", and the approach is to lead with their activity and offer help. For cold outreach, where there is no prior relationship, the tone is "Professional, respectful, brief". There the approach is to lead with the signal, meaning the observed activity that prompted the message, and to be direct about why the sender is reaching out now.